**A 400 error although no call is in progress**

Every async tool call has completed, yet the Claude Messages API rejects the next request with a 400 error. One cause to check is an attempt to compact on demand. The rejection depends on what the history contains: a single running result or late result left in `messages` is enough, whatever the state of the calls. The setting responsible is the `compaction` parameter. Async tools do allow the other kind, compaction at a token threshold, which uses the `compact_20260112` edit.